**`errors.jsonl`: which details per line, and does anyone ever see them?**

For an eval runner built with `/claude-api build-eval`, write one line for every attempt that failed before yielding a scorable output. Each line records the failure class (a timeout or a harness-or-serving error, for example) and the retry count. If the Claude API call itself completed, as when the grader crashed afterwards, add that call's `model` and `usage`, and include the usage in your spend accounting, because those tokens were billed.

The errors are surfaced: for each variant, the report prints the error count next to the case count. The file is append-only across resumes, so a case that failed twice has two lines, and a later success in `results.jsonl` supersedes them.